**A question to send the AWS admins**

The security group at a ski-resort lift-pass company locks its AWS organization down tightly. Dario, who builds the guest-messaging service, can't get one of those AWS accounts to pass Anthropic's access check. He has rerun the setup and read each suggested cause, and nothing matches.

Dario is linking a cloud account in Claude Platform's Verification Portal, and the message is "Couldn't verify access". On AWS, one cause remains once the portal's listed causes are ruled out: a resource control policy that stops principals outside the AWS organization from assuming roles.

His move is to ask the AWS admins one precise question: does a resource control policy block outside principals from assuming roles? He should raise it only after waiting a minute, clicking **Try again**, and going through the causes shown under the message.